Create Listing for Etsy is a plugin in the Claude marketplace. Given a photo and a few facts about a product, it builds an Etsy listing made up of a title, 13 tags, a description and a category. The result is saved as a draft, so the seller can check it.